# Questions from a vim user about keys in Claude Code

**What does `Space` do?**
It has two roles in Claude Code. Among the NORMAL mode motions of vim editor mode, `Space` moves the cursor right. It is also the key for voice dictation, which works only after voice dictation is enabled. You hold the key to record, or run `/voice tap` to get tap-to-toggle instead. The dictation key can be rebound.

**Do the basic motions work?**
In NORMAL mode, `h`, `j`, `k` and `l` move left, down, up and right. For words there are `w` (next word), `e` (end of word) and `b` (previous word). Within a line, `0` goes to the beginning, `$` to the end and `^` to the first non-blank character. Across the whole input, `gg` goes to the very beginning and `G` to the beginning of the last line.

**Can I jump to a character?**
Yes, on the current line. `f{char}` finds the next occurrence and `F{char}` the previous one. `t{char}` stops just before the next occurrence, and `T{char}` stops just after the previous one. To reuse the last of these motions, press `;`, or press `,` to go the opposite way.

**What happens at the edges of the input?**
Once the cursor is at the beginning or end and can't move further, `j`/`k` and `↑`/`↓` browse command history. With nothing in the prompt, `←` opens agent view, whether you are in NORMAL or INSERT mode.